The `system` and `tools` fields must match across models wherever one model prefix-checks another model's `thinking` blocks on the Claude API. The prefix check in preserved thinking confirms that the conversation before a replayed block is unchanged. A prompt or tool set that never varies for a given model can still differ from the one in force when another model wrote the block, and that difference is a break. Sending the same `system` and the same `tools` to both models is the fix in that situation.